**My `match` on block type has a default branch that denies. Fine?**

Change it. Under the Inference hooks protocol (Claude Enterprise only), a content block whose `type` your AI security server doesn't recognize is a forward-compatible addition, and you must not reject the request for that reason. Such a block guarantees one field, `type`. Your policy is free to inspect whatever other fields are present, but it can't count on any of them. In Python:

```python
if block["type"] not in ("text", "tool_use", "tool_result", "attachment"):
    pass  # unknown type: inspect other fields if useful, don't deny for this alone
```